**Q: My orchestrator has turned into a pile of conditional branches as new cases keep appearing. Should I be looking at a different pattern?**

A: Consider a message bus, where agents publish and subscribe to events and a router delivers them. Anthropic's "Multi-agent coordination patterns" (April 10, 2026) says that as conditional logic accumulates in an orchestrator to handle an expanding variety of cases, a message bus makes that routing explicit and extensible. The choice turns on how predictable the workflow is. Orchestrator-subagent fits when the sequence of steps is known in advance, as in code review: receive a PR, run checks, synthesize results. A message bus fits when the workflow emerges from events and may vary with what is discovered, as in security operations.